**`mcpdo connect --dpop`**

`--dpop` sender-constrains an MCP server's tokens with DPoP (RFC 9449) for one `mcpdo` connection. It also applies under enterprise-managed authorization.

```bash
mcpdo connect my-server --dpop
```

A catalog entry with `oauth.dpop: true` already has this behavior. For an ad-hoc target, such as a URL given directly to `connect`, the flag is the only way to set it. `mcpdo` is the experimental connection client in the `@modelcontextprotocol/inspector` package.